Should three experimental features go on one line or three? The question stalls a pull request for a radio station's playlist-blurb writer, which calls the Claude API over HTTP and is tested from the command line.

On the Claude API either style works, because it reads every `anthropic-beta` header in a request. These are equivalent:

```http
anthropic-beta: feature1,feature2,feature3
```

```http
anthropic-beta: feature1
anthropic-beta: feature2
anthropic-beta: feature3
```

The CLI offers the same choice: `--beta feature1,feature2` with commas, or a repeated flag, as in `--beta feature1 --beta feature2`.

One platform breaks the symmetry. Claude Models on Google Cloud (Google managed) reads a single `anthropic-beta` header and ignores any others, so repetition fails to enable the extra betas there. If the station might move to that platform, the comma-separated line is the form to merge.